**I want a light fill on my header cells using the `docx` library, but I've heard shaded cells can come out black in Word. How do I avoid that?**

Set the shading type to `ShadingType.CLEAR`. The docx skill tutorial (docx-js.md), found in the resume-generator demo of the anthropics/claude-agent-sdk-demos repository, flags this as critical: "Always use ShadingType.CLEAR to prevent black backgrounds in Word." The `shading` option goes on the `TableCell` and pairs a `fill` color with that type, as on both header cells of the tutorial's table example:

```javascript
shading: { fill: "D5E8F0", type: ShadingType.CLEAR },
```

`ShadingType` is imported along with the other names through `require('docx')`. The tutorial's "always" means the rule covers any shaded table cell, whatever fill color you choose.